**Q: Our connector has `Chat.Read`, so I figured Claude could search all my Teams messages. Isn't that enough?**

It isn't. In the local Microsoft 365 connector for Claude Desktop, `chat_message_search` covers 1:1 chats, group chats, and channels, but it needs `ChannelMessage.Read.All` in addition to `Chat.Read`. The other Teams read tools work like this:

- `teams_list_chats` lists your chats and their members, so Claude can find a chat to read or post in.
- `teams_list_teams` and `teams_list_channels` list your teams and a team's channels, and need `Team.ReadBasic.All` and `Channel.ReadBasic.All`.
- `teams_list_channel_messages` lists a channel's messages or the replies in one conversation, and needs `ChannelMessage.Read.All`.

`ChannelMessage.Read.All` requires tenant-admin consent in Microsoft Entra before it's listed in the connector's `scope` field.